**Q: I've managed donor data in Raiser's Edge NXT for years. What fields do I actually get on gifts when I go through Claude's Blackbaud connector?**

The Blackbaud connector lets Claude show gift records with four kinds of detail: the donation amount, the date, the donor, and the campaign associated with the gift.

Those details support several everyday fundraising jobs. You can review how engaged a donor has been, gather what you need to prepare acknowledgments, or analyze patterns in giving. Claude pulls the gift records from Raiser's Edge NXT and shows only what your Blackbaud account is authorized to access.